Nadia, a data engineer at a travel agency, compares security results between two Claude organizations. Her code matches on label text and parses phrases in the value column, and she worries that a rewording will break it.

In the Compliance API's security posture response (`GET /v1/compliance/organizations/{organization_id}/security_posture`), the field to join on is each control's `id`. It is the same for every organization and never changes. The `display_name` is the English name to show people. Both `current_value` (the value read) and `desired_state` (the recommended value) are display text whose wording can change, so she should show them and avoid parsing them.

`desired_state` is null when the organization has none. `current_value` is null on a manual control (one only a person can check), while `status` is `not_evaluated`, and while `status` is `not_applicable` because the control applies only when another setting has a certain value.